**Passing results on and tidying up the list**

Fatima heads procurement at a food distributor on Claude Enterprise. She ran a report on her department's Claude usage and now wants to send it to the CFO, keep a copy, and delete an earlier test run.

Fatima has delegated access to smart reports, so she runs them for an assigned scope without being an admin. Her first two wishes work: delegates can share their reports with other members of the organization and download them, the same way admins can. Deleting the test run does not.

Delegates cannot:

- run a report on the whole organization or outside their assigned scope
- see reports other people ran, unless someone shares the report with them
- rename, archive, or delete reports
- open **Manage access** or change who can run reports